**Do I send my Anthropic API key on Claude Platform on AWS?**

*I planned to reuse my bearer-token curl command for fetching a Managed Agents session resource and only swap in the AWS hostname. Is that how it's done?*

The documented example for the beta Get Session Resource endpoint on Claude Platform on AWS uses no Anthropic API key. It authenticates with AWS SigV4 request signing and your AWS credentials:

```bash
curl https://aws-external-anthropic.$AWS_REGION.api.aws/v1/sessions/$SESSION_ID/resources/$RESOURCE_ID \
    -H 'anthropic-version: 2026-10-21' \
    -H 'anthropic-beta: managed-agents-2026-04-01' \
    --aws-sigv4 "aws:amz:$AWS_REGION:aws-external-anthropic" \
    --user "$AWS_ACCESS_KEY_ID:$AWS_SECRET_ACCESS_KEY" \
    -H "x-amz-security-token: $AWS_SESSION_TOKEN" \
    -H "anthropic-workspace-id: $ANTHROPIC_AWS_WORKSPACE_ID"
```

The access key ID and secret go to `--user`, the session token goes in `x-amz-security-token`, and the workspace ID is sent in the `anthropic-workspace-id` header.